**Q: Where does Office keep a sideloaded add-in manifest? I can find a file on my Mac but nothing on the Windows test machine.**

That's expected, because the two platforms store it differently. A sideloaded manifest is one installed locally rather than deployed through Admin Center. The `debug` command of the claude-for-msft-365-install plugin, which supports Claude for Office deployments, describes both locations. On macOS it is a file named `<addin-id>.manifest-*.xml` in each app's `Documents/wef` folder, alongside every other add-in. On Windows it is a registry value under this key:

```
HKCU:\SOFTWARE\Microsoft\Office\16.0\Wef\Developer
```

Windows has no per-add-in file to delete. Clearing the `Wef` folder there is a different and blunter operation.